**Blocks compared with conditional stops in quote-build**

The quote-build skill in Anthropic's Claude for Manufacturing plugin separates conditions that block from conditions under which the estimator can tell Claude to continue. The fields come from the intake form (the customer inquiry record) and the geometry estimate (a per-line estimate that can supply hours).

| Condition | Result | Reason or record |
|---|---|---|
| `field_sources` absent | Blocks | No provenance, so numbers cannot be verified against the customer's package or defended |
| `bid_decision_state` or `line_bid_decision` is `declined` | Blocks the inquiry or line | Listed as not quoted by the estimator's decision; reopening is a new decision |
| `drawing_revision_priced_to` differs from the line's `revision` | Blocks | The estimate describes another part |
| Bid decision is `draft`, or `bid_decision_reset` is set | Quote only if told to in the run | Quote notes it proceeded on an unconfirmed recommendation |
| `recommendation_provisional` is true | Quote if the estimator says to | Questions outstanding at scoring go on the assumptions list |
| `hard_disqualifier_stopped` is true | Quote only on an explicit override | The plant cannot build it as specified; the constraint goes on the exclusions list |
| `approval.status` is `draft` | Its hours are used only if the estimator says so in the run | Internal sheet records who said so and that the model was unconfirmed |

The word `draft` appears twice with related meanings. For the bid, it signals that no ruling covers the inquiry, and the skill has Claude read that from the fields and never from context. For the geometry estimate, it signals an unconfirmed estimate; the opposite value, `confirmed`, means the estimator passed Gate 3 on that model, tolerance reading and operation list.